**Errata for a help-center draft about Claude Platform OAuth**

An editor checked a draft article for a product that uses Claude Platform OAuth, a Beta Service, and replaced four sentences.

**Draft:** "Only members with the Admin role count as administrators."
**Corrected:** A member of a Claude organization is an administrator with either the Admin or the Billing role. This is a definition for Claude Platform OAuth alone, and the same limit applies to its definitions of connection, user profile and identity provider.

**Draft:** "An ID beginning with `ocon_` shows that a company has linked for billing."
**Corrected:** The prefix marks a connection, the record of a link to our app, and two kinds exist. One binds a customer's Claude organization to a user profile, which is our own record for that customer. The other, a sign-in connection, binds a single person's Claude account to the app.

**Draft:** "Once someone signs in with their Claude account, we can charge usage to their employer."
**Corrected:** The access token of a sign-in connection has no ability to bill anyone. Billing is possible with the access token of a customer's connection, and the only party it can bill is that customer.

**Draft:** "To disconnect an account, support must first locate its token."
**Corrected:** The revocation endpoint, `https://auth.claude.com/v1/oauth/revoke`, applies RFC 7009 (token revocation) and also works from a connection ID or a user profile ID. A request names exactly one of `token`, `connection_id` and `user_profile_id`, so a stored `ocon_` ID is enough to identify the link.